A trainer preparing a workshop for health data staff wants a handout with exact tool names, so that attendees recognize them when working with clinical codes in Claude. For the SNOMED CT Terminology connector, built by SNOMED International, the largest group of tools shares the `snomed_` prefix. There are seven:

```
snomed_expand
snomed_get_ancestors
snomed_get_children
snomed_get_descendants
snomed_lookup
snomed_subsumes
snomed_validate_code
```

The connector's stated uses for SNOMED CT, a clinical terminology, are looking up concepts, validating that a code exists and is active, testing subsumption between concepts, navigating ancestors, children and descendants, and expanding value sets with Expression Constraint Language (ECL). All seven tools are read-only, like every tool in the connector.